Developers who want Claude to produce richer and more customized frontend design can find Anthropic's best practices in an article dated November 12, 2025. It explains how to steer Claude away from generic interfaces by putting design guidance into Skills, the on-demand instruction documents that Claude reads at runtime. The piece appeared on claude.com under the title "Improving frontend design through Skills".